**When `AGENTS.md` changes mid-conversation**

A new version of a shared file reaches Claude through two appended messages, while earlier versions stay where they are on Claude API models with preserved thinking, like Claude Sonnet 5.6. Once the next user message is in place, add an `assistant` message holding a block like this, with a fresh `id` per version:

```json
{ "type": "tool_use", "id": "toolu_app_agents_md_1", "name": "read_file", "input": { "path": "AGENTS.md" } }
```

Directly after it goes a `user` message whose `tool_result` has the matching `tool_use_id` and the file's text. The tool must be declared, on the first request or later in a system message, with your code answering its calls. This technique is writing the tool call yourself.